**Forwarding request content unchanged**

"Forward request content unchanged" is one of the LLM gateway requirements for Claude Desktop on 3P, and it applies to models with preserved thinking, where the provider binds each thinking block to the content before it. The gateway must pass `system`, `tools`, and `messages` to the provider just as the session sent them. That includes the attribution block, which Claude Code, the engine behind sessions in the Claude and Code tabs, places first in the `system` array.